**Reference: the tools of the Brightdeck plugin for Claude**

Brightdeck is a plugin in the Claude marketplace for creating presentations and slides that are compatible with PowerPoint. Its listing names fifteen tools, and every name begins with the prefix `deck_`. The listing gives them in alphabetical order; here they are sorted into three groups according to what their names refer to.

*Creating and updating decks (seven tools).* Three tools have "create" in their names and one has "update". The remaining three names refer to answering questions, approving a plan and getting the status of a task.

- `deck_create_presentation`
- `deck_create_presentation_v2`
- `deck_create_blank_presentation`
- `deck_update_presentation`
- `deck_answer_questions`
- `deck_approve_plan`
- `deck_get_task_status`

*Export and retrieval (four tools).* The two export tools carry the names of the formats Brightdeck exports, .pptx and PDF, and both end in `_url`. The other two names refer to getting one presentation and listing presentations.

- `deck_export_pptx_url`
- `deck_export_pdf_url`
- `deck_get_presentation`
- `deck_list_presentations`

*Sharing and permissions (four tools).* These names cover sharing a presentation, getting a share link, listing permissions and revoking a permission.

- `deck_share_presentation`
- `deck_get_share_link`
- `deck_list_permissions`
- `deck_revoke_permission`

A few names are easy to confuse. The list contains both `deck_list_presentations` and `deck_list_permissions`, which differ only in the last word. It also holds `deck_create_presentation` and `deck_create_presentation_v2` as two separate entries.